After updating Claude Code, Petra notices that something is missing. She usually has Claude draft a plan first, and when she accepted it she used to pick a choice that cleared the conversation's context before the work began. That choice no longer appears, and she suspects a bug.

The change was deliberate. Claude Code 2.1.81 (March 20, 2026) changed plan mode to hide the "clear context" option by default. The same release provided a setting to restore it.

Petra adds this entry to her Claude Code settings:

```json
{
  "showClearContextOnPlanAccept": true
}
```

With `showClearContextOnPlanAccept` set to `true`, the "clear context" option is shown again when she accepts a plan in plan mode. Without the entry, the default from 2.1.81 applies and the option stays hidden.